If the onboarding command `/ramp` leaves something out, or the drafting command `/draft` gets a caption format wrong, a law school clinic using Anthropic's legal-clinic plugin should usually look to its configuration file, `CLAUDE.md`. Other common reasons to revisit that file are adding a practice area, a matter arriving in an unusual court (which affects jurisdiction and local rules), and switching among the formal review queue, configurable flags and lighter-touch supervision styles, a switch many clinics make after one semester. This account comes from the plugin's cold-start-interview skill in the claude-for-legal repository.